Customers of a payroll software firm report a confusing form in January, and the quality assurance lead knows the fix will not ship until the next quarterly release. She wants to release faster without letting more bugs through.

Anthropic's Code Modernization Playbook addresses this under development practice evolution. It says legacy waterfall methodologies must transform into continuous integration and continuous deployment (CI/CD) pipelines, with automated testing that catches issues before they reach production. According to the playbook, deployment frequency rises from monthly or quarterly releases to multiple deployments per day, so organizations can respond rapidly to market changes and customer feedback. It says quality improves too, because comprehensive automated testing validates performance, security and compliance requirements as well as functionality.